**Ruby SDK, Claude Managed Agents. Agent and environment exist. How do I start a run?**

Create a session with `client.beta.sessions.create`, pointing it at both. A session needs an agent that already exists, so `client.beta.agents.create` always comes first.

```ruby
session = client.beta.sessions.create(
  agent: {type: "agent", id: agent.id, version: agent.version},
  environment_id: environment.id,
  async_tools: {type: "enabled"},
  title: "Quickstart session"
)
puts "Session ID: #{session.id}"
```

In this code `agent` is the object returned when you created the agent, and `environment` is the result of `client.beta.environments.create`. The typed hash names the agent by both ID and version; the shorter `agent: agent.id` is accepted too. Hold on to `session.id`, because it identifies the session in later calls such as sending messages and streaming events.